**Which Admin API call mints a new API key?**

*My onboarding script already invites users and creates workspaces through `client.beta.organization` in Python. The last step is generating an API key for each team, and I can't find the create method.*

There isn't one. Anthropic's Admin API can list, rename, deactivate, and archive API keys, but it can't create them. New API keys come only from the Claude Console, so that step of your onboarding stays manual.

The key endpoints suit a scheduled audit instead of provisioning. A recurring job can walk the organization's active keys and report on them:

```python
for key in client.beta.organization.api_keys.list(status="active", limit=1000):
    print(key.name, key.partial_key_hint or "-")
```

Keep the invites and workspace creation in your script, and have someone create the keys in the Console afterward.